**Q: Everything I've heard about EFS mentions a portal application. Is that also the route on Amazon Bedrock and Google-managed Claude?**

Those two platforms have their own routes to Enterprise Frontier Safeguards (EFS, in beta). On Amazon Bedrock, you get access through AWS. On Claude Models on Google Cloud (Google managed), you get it through your Anthropic account team, and a company without an account team contacts the Anthropic sales team at https://claude.com/contact-sales.

Check your agreements before starting either conversation. If your company has a Business Associate Agreement (BAA) with Anthropic, EFS is not currently available on Amazon Bedrock or on Claude Models on Google Cloud (Google managed). The Verification Portal application is for Claude Platform, Claude Platform on AWS and Claude Models on Google Cloud (Anthropic managed).